**Where a Workspace's retained safeguards data is stored**

Data retained by Anthropic's safeguards systems for a Claude API Workspace has two destinations. One is an External Storage identified by `external_storage_id`, chosen with `external`. The other, chosen with `internal`, is Anthropic's storage, or the cloud provider's storage when running on that provider's platform; zero data retention organizations can select it only in the Console. When a Workspace that already exists can't move to `external`, the remedy is a new Workspace created with that storage. The setting is `inference_data_privacy.safeguards_storage` in the beta Update Workspace method (`POST /v1/organizations/workspaces/{workspace_id}`), with `anthropic-beta` value `efs-2026-10-01`.